Nobody uses a museum's exhibit-guide chat for long stretches on weekday mornings, and the first visitor after a lull seems to wait longer than the rest. Its developer suspects that the long prompt about the collection is not being served from the Claude API's prompt cache at those moments, and assumes any cache tweak is free.

Three caching-related latency levers are candidates: pre-warming, a longer cache duration and keep-alives. All three cost money. Before measuring one, take its added price from its current documentation page and set it beside today's cost per task. The price of a cache read differs by model, so use the pricing for the model the guide actually calls. With no cost limit set, the default is no extra cost, and a lever that exceeds it is listed with its price as above the limit. Caching changes also need the eval to confirm quality held.